A shopper asks an assistant built on the Claude API where an order is. The app sends that message with its tools configuration, and Claude, with thinking on, replies with thinking, some text and a request to use a tool. The app runs the tool, then sends all of those blocks again plus a `tool_result`. Later the shopper writes something new, which is appended as a `user` turn after the carried-forward inputs and output. These three steps are the first turn, tool result handling and the new user turn of thinking with tool use.